Workload regime, ordinary or frontier-hard, decides what an upgrade to a newer Claude model buys: a lower bill or mainly higher quality. Finding out does not require running the whole grid of tiers and effort levels. A single bounded probe does it, at the entry cell of the model × effort walk, which is the highest cost-plausible new-generation tier at low effort. In the two measured migrations, that cell passed the quality floor on the ordinary eval and failed it on the frontier-hard one.